An application that needs fallback behavior while calling Claude through Amazon Bedrock's `bedrock-runtime` endpoint should handle it on the client, using the client-side fallback pattern. The reason is that the server-side version is among the features this endpoint lacks. That unsupported feature is server-side fallback, which is requested with the `fallbacks` parameter.